OAuth scopes for a Zoom App are added in the Zoom Marketplace, and missing ones can cause a quiet failure. The quick reference in the Zoom plugin's `zoom-apps-sdk` skill pairs the symptom "API call fails silently" with a single fix: add the required scopes in Marketplace. The entry links to the skill's `troubleshooting/common-issues.md` file, which holds its quick diagnostics for common problems.